Google Analytics Skills – Automations.app is a plugin listed in the Claude marketplace and made by Automations.app. It bundles 12 skills for GA4, which is short for Google Analytics 4. The skills cover traffic and attribution, key events, funnels, ecommerce, tagging audits, report QA (quality assurance), the Data API and BigQuery reconciliation. Among them are `ga4-attribution-comparison`, `ga4-ecommerce-reporting` and `ga4-events-and-key-events`.